After a morning of phone screens, a recruiter at a logistics firm has a list of small updates to make. Two applicants should advance, one needs a label, another has a detail to record, and a follow-up task is finished. She wonders whether the chat tool she uses to look things up can also make the changes.

It can, if that tool is the Teamtailor plugin for Claude. The plugin does more than read Teamtailor data; it also acts on candidates and applications. It can move applications between pipeline stages, add tags, set custom fields and manage todos. Those four actions match her list: the stage moves, the label, the recorded detail and the finished task. The marketplace listing shows the kind of wording that works: "Move Anna to the next stage and tag her as top-candidate". The plugin respects the permissions of her Teamtailor user.